Business data varies in how sensitive it is, and the privacy settings of an AI tool should tighten as that sensitivity rises. The choice of tool therefore depends on what the job involves, partly because some AI tools use inputs to train future models. Claude Academy's AI Fluency for Small Businesses course sums up this guidance in the phrase "match the tool to the task."